A help-desk vendor gives every customer its own server address, and each customer types that address in when connecting to Claude. Tomasz, the vendor's platform engineer, now wants Claude to attach screenshots to tickets through the connector.

Moving files between Claude and a tool on an MCP server is the job of file transfers for Claude connectors, built on an experimental MCP extension. His current setup rules them out. If each customer enters their own URL, such as with a **URL pattern** on the Connectors Directory listing, Claude doesn't transfer files.

Two listing setups qualify. The listing can have one server URL that every user connects to, or it can have a fixed set of addresses under **Multiple URLs**. Tomasz would need to bring his customers onto a single shared URL or a fixed set before screenshot uploads can work.